An apartment-hunting agent built on Claude searches the web for listings. Its developer recently opted in to a beta capability for spreading a turn across multiple calls, and the old code for picking up interrupted searches now sometimes gets a 400 back.

The capability is Resumable Messages, in beta on the Claude Messages API, and it changes how a pause is continued. A `pause_turn` stop reason means the server-side loop running server tools reached its iteration limit, which defaults to 10. Without Resumable Messages, an application continues by adding the paused content as an assistant message and resending the request.

When the request enables Resumable Messages, the `pause_turn` response is continued with its resumption token. A continuation request that enables the feature and carries no token can return a 400 error, so the agent's continuation code has to send the token.